**SEP-2663's plan for the Tasks extension**

SEP-2663, a Model Context Protocol proposal created on 2026-04-27, makes tasks an official extension rather than part of the core specification. As an extension, the feature has time to incubate and evolve on further real-world implementation feedback, free of the core specification's release cadence. The stated intention is to promote it into the core protocol after it has stabilized and achieved broad adoption. SEP-2663 is a Final, historical document, so the current MCP specification shows where tasks stand now.